**Side effects of setting `allowedPluginMcpServers` (Claude Desktop on 3P)**

`allowedPluginMcpServers`, the managed-configuration key (since version 2.2553.0) that lists the remote MCP servers plugins can connect in Claude Desktop on 3P (third-party deployments), changes more than remote access once it is set. No entry in it can allow a plugin's local (`stdio`) server. Claude Code also connects no server that a user or a project configures. If a hook checks actions through any of these stopped servers, those actions go ahead by default. Claude Code managed settings usually win without `parentSettingsBehavior: merge`.